**Decision guide: which recovery check fits a failed Plugins API upload**

The Claude Plugins API has two upload endpoints, Create a plugin and Create a version. Neither accepts an `Idempotency-Key`, and a single version cannot be deleted. When an upload returns a `5xx`, when its response never arrives, or when an error might be the result of your own retry, find out what the first attempt stored before you continue. The method depends on the endpoint.

**If you called Create a plugin, resend it.** A marketplace normally holds only one plugin with a given name, so a second create either succeeds or collides with the existing name. The response therefore answers the question. Success means that the first attempt almost certainly stored nothing, and you continue with the plugin in the new response. A `409 plugin_name_taken` means that the name is in use, and you still have to establish whether your first attempt created that plugin.

**If you called Create a version, read before you resend.** A repeated version upload can store the same files twice, so this check is a comparison:

1. Before the upload, record the plugin's `latest_version_id`.
2. After the failure, list the plugin's versions and examine those newer than the recorded one. With nothing recorded, examine those created since your first attempt.
3. If one of them is yours, continue with it. A version is yours when its `created_by` is an `api_actor` with your key's `api_key_id`.
4. If none is yours, send the upload again.

Step 4 carries a remaining risk. Should the first attempt be stored after all, the plugin ends up with two identical versions.

The key that runs these checks needs a read scope as well as `write:plugins`.